**Test plan: can this IAM principal request higher limits on Claude Platform on AWS?**

*Scope.* The **Request higher limits** button on the Claude Console **Rate limits** page goes through the AWS gateway, so AWS IAM actions govern it. Run each case signed in with the Admin role.

| Case | Principal's permissions | Expected result |
| --- | --- | --- |
| 1 | Lacks `aws-external-anthropic:ListAccountRateLimitIncreaseRequests` | **Contact sales** replaces the button, and no error is shown |
| 2 | Has the List action, lacks `aws-external-anthropic:CreateAccountRateLimitIncreaseRequest` | The form opens, and sending it produces an error |
| 3 | `List*` and `Create*` allowed on workspace ARNs only | Neither action is granted, so same as case 1 |
| 4 | Both actions allowed with `"Resource": "*"` | The button appears and the request is sent |
| 5 | `AnthropicFullAccess` managed policy | Same as case 4 |

Case 3 fails because both actions are account-scoped, so a workspace resource never matches them. For any other AWS managed policy, read its policy document and look for a `"Resource": "*"` statement allowing each action.

*Precondition for cases 4 and 5.* They pass only if the organization is eligible for the form. With HIPAA readiness enabled, a Zero Data Retention (ZDR) arrangement, or customer-managed encryption keys (CMEK) turned on, expect **Contact sales** or a send error whatever IAM allows. Record that result as correct. Such organizations give the same details to their Anthropic account representative or to Anthropic support at support.claude.com.

*Repeating the plan for another organization.* The Claude Console has no organization switching for Claude Platform on AWS. Sign out, then authenticate again through the AWS Console with the IAM role for the other organization's AWS account.